The `user_agent` field in the Claude apps gateway's `inference` audit events helps an administrator look for a program other than Claude Code that is using a developer's gateway token. Claude Code and Claude Desktop send a value that starts with `claude-cli/` or contains `Claude/`. Any other value in that developer's events points to a different program. The check requires Claude Code v2.1.340 or later on the gateway server. It isn't conclusive: a program can send the same value as Claude Code, and the gateway can't verify which program is signing in.